`linkedIssues` is a parameter of the TestDino release tools with a strict format rule. The `testdino-releases` skill in the TestDino plugin says it "must be sent as a JSON array for create and update operations." Those operations are performed by the tools `create_release` and `update_release`. The skill words this as a requirement, whereas its guidance on the `type` parameter accepts two forms and only calls canonical lowercase values the safest.